**Worked example: three verdicts from Claude 3.5 Sonnet as judge**

The Claude Cookbook guide "Retrieval augmented generation" (July 2, 2024) tested a pipeline in which Claude 3 Haiku answered questions about the Claude documentation of that time, and Claude 3.5 Sonnet compared each answer with a reference. Three recorded verdicts show where the line fell.

**Deploying a Voyage model: correct.** The reference process was to subscribe to the model on AWS Marketplace, agree to the terms, obtain the Product ARN for the region, create a JupyterLab space in SageMaker Studio, and deploy the model with that ARN using Voyage's notebook. The generated answer covered every step with slightly more detail, and it passed.

**Claude 3 Haiku compared with Claude Instant 1.2: correct.** The reference said that Claude 3 Haiku had vision capabilities and was faster, more performant, more intelligent and more up to date. The generated answer added context windows and pricing, which contradicted nothing, so the extra material cost it nothing.

**JSON output through tool use: incorrect.** The reference made three points: provide a single tool, set `tool_choice` to instruct the model to use that tool, and write the tool's name and description from the model's perspective, because the model passes the input to the tool. The generated answer spoke of tools in the plural, never mentioned `tool_choice`, and skipped the point about perspective. Its general implementation details might have been useful, yet it failed.

Across these cases, matching substance earned a pass regardless of wording or additions, while missing key points of the reference earned a fail.